**Q: My understanding is that with Pydantic models I shouldn't be writing my own range and length checks inside each MCP tool. Have I got that right?**

You have. The Python best practices in Anthropic's mcp-builder skill (anthropics/skills repository) say to define clear Pydantic models for all input validation and to avoid manual validation by letting Pydantic handle it with constraints. They also say to always include type hints for function parameters and return values. These fields come from the `UserSearchInput` model in the guide's example:

```python
query: str = Field(..., description="Search string to match against names/emails", min_length=2, max_length=200)
limit: Optional[int] = Field(default=20, description="Maximum results to return", ge=1, le=100)
```

The constraints `min_length`, `max_length`, `ge` and `le` carry the checks. The tool's signature is fully annotated: `async def example_search_users(params: UserSearchInput) -> str`.